The 5-minute cache, the default lifetime (TTL) in Claude's prompt caching, is typically the weaker choice for the Message Batches API. It is common for batch requests to take between 5 minutes and 1 hour to complete. Given that range, writing the shared prefix to the 1-hour cache usually works better and can help improve cache hits. Hits in batches remain best-effort with either lifetime, because requests can run concurrently and in any order.